Someone who wants IDC research and data worked into the answers, outputs and artefacts that Claude produces, with a citation attached to every figure, needs a link between Claude and IDC's research library. The Claude marketplace on claude.com lists a connector for this purpose, named IDC Quanta. Its listing says that the numbers it brings into Claude's work are each cited back to their origin in IDC's material.